**A member shared a plugin with someone new, and no timestamp moved**

Sharing changes are invisible to a job that watches a plugin's modification time in the Claude Enterprise Plugins API. The same holds for installation settings and for a `content_scan` result that changes by itself. Three events do count: a different version becomes served, the plugin becomes pinned (`served_version_pinned` reads `false` before that and `true` afterward), or, normally, a new version is stored. A waiting version is the exception to the last, registering once it is served and not necessarily earlier. The timestamp with these rules is `updated_at`.